A developer holding a .csv export and an .xlsx workbook must treat them differently when sending them to Claude. The .csv is plain text, like .txt and .md, so it can be uploaded to the Files API as `text/plain` and cited by `file_id`. The .xlsx is binary, as is .docx, and needs conversion to text or PDF first. These rules govern what the Messages API `document` content block accepts.